A product manager at a furniture retailer is scoping a support project and asks the first question on his list: where can this thing actually live? He has a website, a mobile app, and staff who work in Zoom all day.

The partner-built Zoom plugin for Claude, kept in Anthropic's knowledge-work-plugins repository, calls this part of its Contact Center architecture the Integration Surface layer. It lists three options. The first is a Zoom Contact Center App, which is a webview embedded in the Zoom client. The second is the Web SDK/Campaign SDK on external sites. The third is the Android/iOS native SDK.

His website maps to the Web SDK/Campaign SDK, his mobile app to the native SDK, and a tool inside Zoom to the Contact Center App. The plugin's architecture pattern is meant to work across all three.